A developer is building a data-cleaning tool for a library's book catalog, and her setup script must provision everything from Ruby code. She wants a cloud place for the agent's work with limited networking, while still permitting package managers and MCP servers.

In Claude Managed Agents, that configuration is an environment, which sessions refer to by ID. The Anthropic Ruby SDK creates one with `client.beta.environments.create`, which takes a `name` and a `config` hash:

```ruby
environment = client.beta.environments.create(
  name: "my-dev-env",
  config: {
    type: "cloud",
    networking: {type: "limited", allow_package_managers: true, allow_mcp_servers: true}
  }
)
puts "Environment ID: #{environment.id}" # env_...
```

Here `type: "cloud"` is the environment's type, and the nested `networking` hash has its own `type` of `"limited"` with the two allowances set to true. The returned `environment.id` has the form `env_...`, and she passes it as `environment_id:` to `client.beta.sessions.create`.